A single linked Google Cloud project, meaning a project that you have proved to Anthropic you administer, covers both Claude Models on Google Cloud (Anthropic managed) and Claude Models on Google Cloud (Google managed). Timing matters for the Anthropic managed form. If you set it up after the project was linked, refresh the link in the Verification Portal. The refresh verifies the project again and links the project's new Claude Platform organization to yours. You can't undo that link yourself, so check for reasons to wait before refreshing.